Priya maintains a code-review bot built on Claude Managed Agents. An agent session is already running with a GitHub repository attached, and she needs to change the credential for that one attachment. She has been scanning the API for a PATCH route and finding nothing.

The call she needs is Update Session Resource, a beta Managed Agents endpoint of the Claude API. It uses the POST method:

```
POST /v1/sessions/{session_id}/resources/{resource_id}
```

A session resource is something attached to an agent session, such as a repository, a file or a memory store. This endpoint updates one such resource by accepting a new `authorization_token` in the body. Currently only `github_repository` resources support that token rotation, which matches Priya's case. Example requests send `anthropic-beta: managed-agents-2026-04-01`.